A support lead at a bookkeeping app asks a developer for a panel showing what the company has stated about each customer in the Claude API: country, status, onboarding date and internal reference. The developer needs to know where these appear after an edit.

They sit in `external_user_details`, the part of a user profile that holds details about the entity as the platform states them. In the example response of the Claude API's Update User Profile endpoint, `POST /v1/user_profiles/{user_profile_id}`, it has seven fields: `account_status`, `country`, `email_hash`, `entity_type`, `name_hash`, `onboarded_at` and `reference_id`.

```json
{
  "external_user_details": {
    "account_status": "active",
    "country": "US",
    "email_hash": null,
    "entity_type": "business",
    "name_hash": null,
    "onboarded_at": "2024-11-02T08:15:00Z",
    "reference_id": "user_12345"
  }
}
```

The example response shows `null` for two fields, so the panel should handle it. In an update request, `null` is rejected.